Marco, a freelance developer building a booking assistant for a hair salon, read about new tools for refining and testing prompts and assumed they might be reserved for large companies or a waiting list.

At the October 14, 2024 announcement, Anthropic stated that three features were available to all users in the Anthropic Console. The prompt improver has Claude automatically refine an existing prompt. Example management keeps examples in a structured format in the Workbench. Ideal outputs is an optional column in the Evaluations tab that helps grade model outputs on a 5-point scale. As a Console user at that time, Marco could use all three for his salon prompts. Anthropic directed readers to its docs to learn more about improving and evaluating prompts with Claude.